During a cloud cleanup, an infrastructure lead plans to repoint his company's Claude encryption setup at a different key in its key management service (KMS). Several workspaces have been using the current setup for months, and he expects to simply overwrite the old details.

The Claude API does not allow that edit. The setup is an external key config, a CMEK record owned by the organization, and workspaces attach to it. As soon as any workspace references the config, its provider fields become effectively immutable. The reason is practical: data that has already been encrypted needs that config in order to be decrypted.

With the beta Update External Key endpoint, `POST /v1/organizations/external_keys/{external_key_id}`, he cannot change `provider_config` or `geo` on this referenced config. He can still change `display_name`, which is editable at any time, for example to label the key more clearly for his team.